A submission in the developer portal for Anthropic's directory, at claude.ai/directory/manage, covers one plugin folder. It does not cover a whole GitHub repository when that repository holds more than one plugin. A repository with three plugin folders, for example, needs three submissions if the developer wants all three plugins listed in the directory.